Identifying a beta skill version in the Anthropic Go SDK by a Unix timestamp ended with release 1.68.0 on 2026-08-27, which removed the `Version` field that held it. From that release a `BetaSkillVersion` was addressed by its `skver_…` `ID`. On the Skill object `BetaSkill`, the field `LatestVersion` was replaced by `LatestVersionID`. The field formerly called `DisplayTitle` became `DisplayName`, both on `BetaSkill` and on `BetaSkillNewParams`.